**Which tool serves which need**

Syncing tasks with a project tracker can go through Asana, Linear, Atlassian, monday.com or ClickUp. Discovering action items in email and calendar relies on Microsoft 365, which doubles as the office suite for documents. Team context and message scanning come from chat in Slack, and reference documents come from Notion, acting as the knowledge base. These tools make up the included MCP connections listed in the README of the productivity plugin, in Anthropic's knowledge-work-plugins repository.